`client.messages.batches.cancel()` is the Python SDK method for the cancel endpoint of Claude's Message Batches API, which processes many Messages requests asynchronously. The method applies to a batch that is currently processing. It takes the batch ID as its argument and returns the batch object.

```python
import anthropic

client = anthropic.Anthropic()

MESSAGE_BATCH_ID = "msgbatch_01HkcTjaV5uDC8jWR4ZsDV8d"

message_batch = client.messages.batches.cancel(
    MESSAGE_BATCH_ID,
)
print(message_batch)
```